# Preparing a Bash hook script to run

Saving a script into `.claude/hooks/` is not enough for Claude Code to use it as a hook on macOS or Linux. The file has to be executable, and the example Bash scripts that read JSON input, `block-rm.sh` among them, also need their JSON parser installed and reachable through `PATH`. That parser is `jq`. The execute permission comes from one command, issued in the project directory:

```bash
chmod +x .claude/hooks/block-rm.sh
```